Hana runs the collector that receives her company's Anthropic traces. Her access logs show requests to a path ending in `/v1/traces`, yet the address she reads back through Terraform has no such ending. She suspects a mismatch.

The difference is expected. In Anthropic's Terraform provider, the `endpoint_url` attribute of the `anthropic_telemetry_destination` data source is the base URL of the destination's OTLP/HTTP endpoint, exactly as registered. On delivery, the API appends the per-signal path, such as `/v1/traces`, to that base.

There is one exception: when `traces.endpoint_url` is set, the path isn't appended, and that attribute holds the full URL that the API posts traces to. Hana should read both attributes. If `traces.endpoint_url` is `null`, traces go to `endpoint_url` plus `/v1/traces`.